A tutoring software company has submitted its application to offer school-network customers their own controlled storage for retained Claude prompts and responses on Amazon Bedrock. The lead developer keeps checking her inbox and is unsure whether she may move on.

Anthropic reviews every application to become an Enterprise Frontier Safeguards (EFS) platform, meaning a company that offers EFS to the customers it serves through Amazon Bedrock. She can check the outcome herself with the AWS CLI:

```bash
aws bedrock get-trusted-access-program \
  --program-identifier anthropic-efs-platform \
  --region us-east-1
```

The application is approved when this command returns the status `eligible`. The identifier to query is `anthropic-efs-platform`, the same one used to start the application. After approval, she turns off EFS and Enterprise Data Controls at the account level, then enrolls the AWS account in the platform program.